**Decision guide: which credential can manage admins through the Claude Admin API?**

Managing admins covers four operations in a Claude Console organization: inviting an admin, giving a member the admin role, changing an admin, and removing one. Only some credentials can perform them, so begin with who or what sends the request.

*An admin working from a terminal.* Sign in with the `ant` CLI and use the resulting access token. It can manage admins provided that the person who signed in is an admin. Organizations with IP allowlisting on add a condition: the token must be used from an address that is on the list.

*A job that gets its token from a federation rule.* This token cannot manage admins. Holding the `org:admin` scope does not change that.

*A tool that sends an API key.* The key works for these operations only after an admin turns on the exception for API keys, the Claude Console setting **Allow API keys to perform sensitive actions**. A personal key or service account key has a second requirement: the account linked to it must be an admin too.

One kind of job deserves a closer look before it receives a credential that can manage admins. A script that copies members and roles from an identity provider, an HR system or a similar system can then remove your admins or strip their admin role. Check how the script handles admins first.